A fintech team's metrics job closes each day's bucket at midnight and never reopens it. Its count of removed cloud sessions comes out lower than the engineers expect.

Most Compliance API Activity Feed entries are queryable within 1 minute, but `ccr_session_deleted`, which records the deletion of a session in the cloud, can be late. After the Compliance API or the retention policy deletes the session's chat, the activity can take hours or days to arrive. Its `created_at` still holds the deletion time, so it lands in a bucket that was already closed.

Query older windows again and deduplicate on `id`, using a key with the `read:compliance_activities` scope:

```bash
curl --fail-with-body -sS -G \
  "https://api.anthropic.com/v1/compliance/activities" \
  --data-urlencode "activity_types[]=ccr_session_deleted" \
  --data-urlencode "created_at.gte=2026-04-01T00:00:00Z" \
  -H "x-api-key: $ANTHROPIC_COMPLIANCE_ACCESS_KEY" \
  -H "anthropic-version: 2026-10-21"
```

Sessions deleted because a user deleted a scheduled task get no such activity, however often the job looks.